A data manager building case report forms needs a consistent way for sites to record how bad each side effect was, so that one investigator's "moderate" matches another's.

Protocols drafted with Anthropic's clinical-trial-protocol skill, from the healthcare plugin in anthropics/healthcare, grade adverse event (AE) severity with CTCAE v5.0, the Common Terminology Criteria for Adverse Events. ADL below means activities of daily living.

- Grade 1 (Mild): asymptomatic or mild; no intervention
- Grade 2 (Moderate): minimal intervention indicated; limiting instrumental ADL
- Grade 3 (Severe): medically significant; hospitalization or disabling; limiting self-care ADL
- Grade 4 (Life-threatening): urgent intervention indicated
- Grade 5 (Death): death related to the AE

For Grades 1 through 4, the skill has Claude add 2-3 examples. The grade is recorded separately from whether the event is serious.